**Q: I'm new to TRES and my manager asked me to onboard a client through Claude Code next week. What should I have ready when I start?**

Expect three questions at the start. The tres-onboarding skill in the TRES Finance plugin has Claude ask for:

- the name of the entity, customer or account
- any wallets or exchange accounts you already have ready, whether as a file, a list or some other form
- whether you have a target date in mind for the onboarding

Claude asks these in plain chat text, with no widgets or forms, so you can simply type your answers. After that it shows you the 8-step roadmap and asks if you're ready to begin.